A scheduling coordinator starts each week by working out due dates and checking who is booked when, all in Filevine. He asks a colleague whether Claude has anything for the calendar side of his job.

Two tools in the Filevine API Connector apply. The connector, listed in the Claude marketplace as Filevine, gives Claude access to the Filevine API, and its tools are the named operations it offers. The relevant pair is:

```
get_deadlines_timely_calculations
get_fv_app_Appointments
```

The first, `get_deadlines_timely_calculations`, is for deadline calculations, which covers his due-date question. The second, `get_fv_app_Appointments`, is for appointments, which covers the bookings. He can get both by selecting "Add to Claude" on the listing, and the connector will respect the Filevine permissions and access he has as the connected user.